`organization_binding_mismatch` is the drop reason for a thinking block sent by an account other than the one that produced it or one linked to it. It is reported for blocks from Claude Haiku 5.5, Claude Fable 5.2 and Claude Mythos 5.2 on the Claude API and, where offered, Google Cloud Vertex AI. For Claude Haiku 5.5 the entry appears with the beta header:

```
{"type": "thinking_dropped", "reason": "organization_binding_mismatch", "path": ...}
```

Blocks from Claude Opus 5.6 and Claude Sonnet 5.6 also work only in the producing account or a linked one.